**Fixing a Claude API batch rejected over `fallbacks`**

*My batch came back with a 400 saying `fallbacks` isn't supported. How do I find the culprit, and what about refusals?*

Look at the start of the error message. It has the form `requests[{index}] (custom_id='{custom_id}')`, which gives you both the position of the offending request and its `custom_id`. Delete `fallbacks` from that request, and check the others for it, because any request carrying the field gets the whole batch rejected.

The field controls server-side fallback, a beta feature in which the API retries a refused request on a different model, and batches can't use it. To handle refusals in a batch, follow Anthropic's separate procedure, "Retrying refused batch requests."